Marcus maintains setup scripts for a small agency. He copied an older line that registered a tool server with extra options such as a scope and headers, added `--web` so the server would land on his claude.ai account, and got `--web takes only a name and an https address`.

In Claude Code, `claude mcp add --web` adds a remote MCP (Model Context Protocol) server to a claude.ai account as a connector. It accepts two arguments only, the name first and then the full https address:

```bash
claude mcp add --web <name> <url>
```

Marcus has two ways forward. He can remove the options that the message names and rerun the command. If he needs a scope, headers, or OAuth options, he drops `--web` and uses `claude mcp add --transport http`, which adds the server to his Claude Code configuration. Wrong argument order produces `--web needs a name, then an https:// address`.